A company that uses Anthropic's Terraform provider is in a lawsuit and is weighing a counterclaim that some contributed code in the provider infringes one of its patents. Its litigation counsel, Owen, checks what the company might lose by filing.

The relevant clause is in section 3 of the Anthropic Terraform project's Individual Contributor License Agreement (CLA) v2.2. It applies when any entity institutes patent litigation against the contributor or any other entity, alleging that the contribution, or the Work (the Anthropic product contributed to), constitutes direct or contributory patent infringement. A cross-claim or counterclaim in a lawsuit counts. In that case, any patent licenses granted to that entity under the agreement for that contribution or Work terminate. Termination takes effect as of the date the litigation is filed, so Owen's client would lose those licenses on filing day.